**Can the published text of a Stable MCP extension be edited?**

An editorial correction is allowed whenever it is needed, provided that no implementation's requirements change as a result. Anything beyond that is off limits, because the published text is immutable. The rule applies to the revisions in which a Stable Model Context Protocol extension is published under SEP-3392 (Extension Lifecycle, created 2026-09-25). Each one is tied to a core protocol revision, so a snapshot such as `specification/stable/<name>/2026-07-28/` sits beside `specification/stable/<name>/draft/`.